**Recognizing a successful Plugin deletion**

An HTTP 200 whose body resembles the JSON below tells a Claude Enterprise organization that the Claude API has permanently deleted a Plugin:

```json
{
  "id": "plugin_01JyHfbRkZvD1gW7oTqXc3Ne",
  "plugin_id": "plugin_01JyHfbRkZvD1gW7oTqXc3Ne",
  "type": "plugin_deleted"
}
```

It is the reply to `DELETE /v1/organizations/plugins/{plugin_id}`, the Delete Plugin endpoint of the Plugins API. The sample shows three fields, with the Plugin's `plugin_`-prefixed ID appearing twice. The name of this response object is `BetaDeletedPlugin`.